A platform engineer at a manufacturing company downloads the archive of a plugin that the company itself owns, then searches the Compliance API activity feed for the download and finds nothing. He suspects a broken setup, but the result is expected. With the Download Plugin Version Archive endpoint of Anthropic's Plugins API (`GET /v1/organizations/plugins/{plugin_id}/versions/{version}/content`, Claude Enterprise only), downloads of organization-owned plugins are not recorded on the feed.

The only downloads that can appear there are those from members' personal plugin marketplaces, logged as `claude_plugin_archive_accessed` events. Those appear only while activity events are captured for the plugin's organization, and without a guarantee. If the engineer wants a history of downloads of organization-owned plugins, the activity feed will not supply it.